**Glossary: five terms behind Claude Tag API error messages**

The Claude Tag API is a beta for Claude Enterprise organizations only. A Bundle, mentioned below, holds instructions, repositories, plugins, credentials, and domain entries.

**Added repository entry.** This is an entry that a current read doesn't show in the same list. Repository errors such as `repository_not_available` arise from requests that contain one, and they have status `400`.

**Channel setup error.** Setting up a Slack channel takes two steps: the API creates the setup and then applies settings. This kind of error says that step one worked and step two didn't. The new ID is returned in `error.details.slack_channel_id`, and it isn't dependable when the code is `slack_channel_set_up_settings_conflict` (`409`).

**CMEK.** The abbreviation means customer-managed encryption keys. The code `cmek_not_ruled_out` (`400`) covers an organization that uses CMEK, one that is approved for it, and one whose setup leaves Anthropic unable to exclude it. Such an organization can't add repositories or plugins, or add or update credentials or domain entries. Its Anthropic account team can say what remains changeable.

**Place.** In a message, this word means a channel or workspace. It appears in one of the three `slack_channel_set_up_settings_conflict` messages, "the place was removed while this request ran; read it again and retry". The others are "the settings changed while this request ran; read them again and retry" and "the channel changed while this request ran".

**Unsupported attachment.** A Bundle may be attached to something that the API can't edit for, such as the organization, an environment, a member's account, a project, a member's one-to-one chat with Claude, or an Enterprise Grid as a whole. Change requests then get `400` and `bundle_attachment_not_supported`, including requests that would alter nothing. The API can still delete that Bundle's credentials, and other edits belong in claude.ai.